A developer reviews the Claude agent that upgrades dependencies in his company's repositories, finds its opening instructions stuffed with old ritual, and pencils a large saving into the budget before running anything.

A prompt audit shows what is wrong with a prompt; only measurement shows what the flaw costs. In one measured case, a dated opener forced plan files, a re-read after every edit and a full test suite after every change. It audited as an obvious cost win, with a point prediction of a ~32% cut. The cleaned opener saved nothing, because per-run cost was bound by turn count and context growth, not by opener text.

He should hold the budget line until a cleaned prompt has run on his own eval with the model frozen. Before that run, he names the cost bar it must beat, so that a miss closes the question.